**`claude plugin eval`**

`claude plugin eval` is a Claude Code command for plugin developers. With it you write eval cases and compare the results the plugin produces against a run without the plugin.

```bash
claude plugin eval
```

Its job differs from that of `claude plugin validate`, which checks a plugin folder for syntax and schema errors. The eval command is about the plugin's results rather than whether its files parse.